**Workflow checklists in Agent Skills**

A workflow checklist is a list of steps that an Agent Skill, a set of instructions centered on `SKILL.md`, provides for particularly complex workflows. Claude copies the list into its response and checks off items as it progresses. Both Claude and the developer can use it to track a multistep workflow. The PDF form filling example provides this one:

```
Task Progress:
- [ ] Step 1: Analyze the form (run analyze_form.py)
- [ ] Step 2: Create field mapping (edit fields.json)
- [ ] Step 3: Validate mapping (run validate_fields.py)
- [ ] Step 4: Fill the form (run fill_form.py)
- [ ] Step 5: Verify output (run verify_output.py)
```